**Keeping a long stream of related tasks together**

Kwame is relaunching his studio's online shop. The job includes a new checkout, a product import, and a round of bug fixes. He has been opening a fresh Claude Code conversation for each piece and tracking them all in a spreadsheet, acting as the coordinator himself.

Projects in Claude Code is the feature for this kind of work, and it is in public beta. With Projects, Claude coordinates a stream of related work from one ongoing conversation. Claude runs each task in a separate session, called a thread. A session is a conversation with its own independent context window.

For Kwame, the shop relaunch becomes the single ongoing conversation he returns to. The checkout, the import, and the bug fixes are tasks that Claude runs in threads of their own.